**Stale branches after hook-created worktrees are removed in Claude Code**

A branch can outlive its worktree when a `WorktreeCreate` hook created both. All that Claude Code learns from that hook is the returned directory path, so it has no knowledge of the branch and will never delete it. If your creation script makes a new branch for each worktree, put the matching branch deletion in the cleanup hook, `WorktreeRemove`.